**Troubleshooting: a missing button or chat when deleting Claude conversations**

These entries apply to Claude's consumer products, such as Claude Free and Claude Pro.

**On claude.ai, "Select" doesn't appear when I try to delete several chats.**
The usual route is to open recent chats, hover over a conversation, click "⋮" and click "Select." If the option is absent, click the filter icon first. A library with a Chats tab uses a different button: hover over a chat, click "···" and then "Select." If your library shows tabs but none is named Chats, hover over a chat in Recents and select its checkbox.

**On claude.ai, "Select all" picked artifacts as well as chats.**
Narrow the list before selecting. Choose the library's "Chats" tab, or set Type to "Chats" (on Recents if tabs are shown). Then use "Select all" at the top or the checkboxes on the left of each conversation, click "Delete," and click "Delete" again to confirm.

**In Claude for iOS, the conversation isn't in the side menu.**
Tap "View all" or "Show more." Once the conversation is visible, touch and hold it and tap "Rename" or "Delete." A deletion needs a second tap on "Delete" in the confirmation prompt.

**In Claude for Android, I can't find the chat list for deleting several conversations.**
The side menu entry may read "Chats," "All chats," or "View all." With none of them showing, tap "Search." Touch and hold one conversation to select it, tap the others, tap the trash icon, and finish with "Delete" in the confirmation prompt.